While writing a command-line admin tool for a tutoring startup, a Go developer wants to print the bulk essay-feedback jobs the company has sent to Claude. She reaches the options struct for the listing call and wonders how to write the number 20 for the limit.

The jobs are Message Batches, which are Messages API requests processed asynchronously through the Message Batches API. In the Claude Go SDK, the listing options live in `anthropic.MessageBatchListParams`, and its `Limit` field is set with the `anthropic.Int` helper: `Limit: anthropic.Int(20)`.

```go
params := anthropic.MessageBatchListParams{Limit: anthropic.Int(20)}
iter := client.Messages.Batches.ListAutoPaging(ctx, params)
for iter.Next() {
    fmt.Println(iter.Current().ID)
}
if err := iter.Err(); err != nil {
    log.Fatal(err)
}
```

She wraps the number in `anthropic.Int`, hands the struct to `ListAutoPaging`, and reads each batch ID from the iterator.